Someone who wants to see, step by step, what Claude does when it helps plan payroll, close the month, or produce a Monday brief can follow a guided tour on Claude Academy. Those three workflows come from the Claude for Small Business plugin, and the resource that walks through them is called "Using Claude for your small business".